**Q: Why is hCaptcha showing up in our proxy's block log when staff try to log in to Claude Console? Is it safe to ignore?**

Don't ignore it, because it can break the login. Sign-in for Claude Console and claude.ai loads a browser check from hCaptcha, and sign-in can fail when that check is blocked. hCaptcha's hosts lie outside Anthropic's inbound IP addresses (the ranges your network connects to for Claude services), so allowing those ranges doesn't let the check through. Add both of these on a network that restricts outgoing traffic:

```text
hcaptcha.com
*.hcaptcha.com
```

hCaptcha is one example. Claude Console and claude.ai load resources from other hosts that the inbound addresses don't cover.